**Q: I'm writing error handling for our script that adds credentials to Claude Tag Bundles. Which specific codes can come with a 403?**

Five codes carry HTTP status 403 on the Create Bundle Credential endpoint of the beta Claude Tag API, `POST /v1/organizations/claude_tag/bundles/{bundle_id}/credentials`, which adds a secret for an outside service to a Bundle:

- `api_key_scope_missing`
- `claude_tag_writes_not_enabled`
- `compliance_configuration_restricted`
- `organization_level_scoped_api_key_required`
- `remote_sessions_not_enabled`

Each appears as the value of `error.details.error_code` in the response body, so match on that field to tell the five apart. The endpoint's other specific codes use status 400 or 409. It can also return the general HTTP errors of the Claude API, so keep a fallback branch for those.